**Decision guide: matching a marketer's question to a tool group in the Braze connector for Claude**

The Braze connector, listed at claude.com/marketplace/plugins/braze in the Claude marketplace, is described as a way for Braze marketers to answer questions, analyze trends, and provide insights with Claude. Its tools are named after the Braze subject that they concern, so the subject of a question points to a group of tools.

**Is the question about a campaign?** Three listed tools carry that word: `get_campaign_list`, `get_campaign_details`, and `get_campaign_dataseries`.

**Does it concern a catalog or the items in one?** The catalog group also has three members, which are `get_catalogs`, `get_catalog_items`, and `get_catalog_item`.

**Is it about events?** The connector lists `get_events`, `get_events_list`, and `get_events_data_series`. The first two have similar names and are listed as separate tools.

**Does it mention custom attributes or DAU?** Each has a listed tool of its own: `get_custom_attributes` for the first and `get_dau_data_series` for the second.

**Is the subject an integration?** Two tools apply, `get_integration_list` and `get_integration_job_sync_status`. The second is named for the sync status of an integration job.

A question about a trend can be narrowed further by name. Among the groups above, the tools named for a data series are `get_campaign_dataseries`, `get_events_data_series`, and `get_dau_data_series`. The catalog and integration tools listed here have no data series name.